**Q: Is there a concrete example of Anthropic's CLUE handling a real-world type of request, say an access review?**

Anthropic's security team demonstrated CLUE (Claude Looks Up Evidence), its Claude-powered detection and response platform, on a common data governance scenario. The task was to check whether three contractors had accessed any documents they shouldn't have over the past two months. According to technical lead Jackie Bow, that kind of investigation would typically take at least half a day of manual work, including querying access logs, cross-referencing permissions and reviewing document classifications. With CLUE, Claude read the request, formulated a plan and generated the queries. The investigation was over in minutes and produced a summary and recommendations, with full transparency into every query run.